**Q: If I choose "Hidden at sign-in" for an identity provider in our Claude parent organization, does that block everyone from using it?**

No, hiding it isn't the same as blocking it. "Hidden at sign-in" removes the identity provider from every sign-in page, and the change takes effect as soon as you select it. Users can still sign in from its tile in your identity provider's app dashboard, if your identity provider shows one. Claude then asks them to confirm their email address.

You'll find the option on the identity provider's page under **Single sign-on**, in "Show this identity provider on the sign-in page?". It's part of split domains (one domain routed through several identity providers), in beta for parent organizations enrolled in centralized management, on Enterprise plans and Claude Platform.